**Each user turn gets a build-status line when it's sent, but we don't save that line to history. Harmless?**

Not on a model with preserved thinking, such as Claude Fable 5.2. The Claude API binds each `thinking` block to every message before it, exactly as sent. If request 1 carried the status line and request 2 replays that turn without it, the turn has been edited, and the reasoning after it is dropped or the request fails.

Reminders and token counts behave the same way. Rebuilding the text on the next request is an edit too, just like removing it. A diff of consecutive requests shows a stripped reminder like this:

```text
messages[2] (user) content[1] (text) removed: {"text":"<reminder>Answer in one sentenc...
```

Search your code for anything appended to a user turn for one request only.